**A colleague told me every invite has to list RBAC groups and pick a seat tier. We haven't set up groups at all. Is that right?**

Neither is needed. The smallest body for the Claude API's Create Invite endpoint (POST `/v1/organizations/invites`) has two fields:

```json
{"email": "user@example.com", "role": "user"}
```

`rbac_group_ids`, the list of RBAC group IDs assigned to the user when the invite is accepted, is optional and can be omitted. A non-empty array is accepted only for a Claude Enterprise organization with RBAC groups, requires the key to carry the `write:rbac_groups` scope, and holds at most 100 items. No seat-tier parameter exists. On plans with a finite pool of purchased seats, the invite automatically takes a seat from the lowest tier with availability.